Outcome-oriented sessions in Claude Managed Agents (beta) are marked "Not eligible" for HIPAA. In such a session the developer describes the desired end result and supplies a rubric, a markdown list of scoring criteria, and the agent iterates while a grader checks its work. That HIPAA status is not particular to outcomes, since it is stated for all Managed Agents sub-features. Any workload that requires HIPAA eligibility therefore cannot be built on outcomes or on another sub-feature of Managed Agents.